Workload Identity Federation for the Claude API is configured in the Claude Console, where users set up issuers and federation rules. After that setup, the SDKs take care of exchanging tokens and refreshing them on the user's behalf. The feature replaces long-lived API keys with short-lived tokens from the user's own identity provider.